So that fresh material gets drilled, bar practice questions can lean toward the topics a student is scheduled to study this week. The weighting applies only if the student has a study schedule. Claude receives this instruction, under the heading "Schedule integration," from the bar-prep-questions skill, one of the skills in the law-student plugin of Anthropic's claude-for-legal repository on GitHub.